**Two instructions for one commit**

At a fintech startup, Daniel's Claude Agent SDK agent makes commits for the team. His prompt says to write messages like `PROJ-142: fix login redirect` with no trailers. He planned to repeat that rule more forcefully to make sure it held.

Repeating it leaves the real problem in place. Claude Code adds its own built-in context to the session, and it still tells Claude to end each commit message with a `Co-Authored-By` trailer. Claude therefore receives two conflicting instructions for the same commit.

The rule to follow is to turn off a piece of built-in context whenever the agent supplies its own version of the same guidance. For Daniel, that means setting `attribution.commit` and `attribution.pr` to empty strings through the `settings` option, which removes the trailer and the pull request footer.